**First script: live reasoning summary in the terminal with Claude Opus 5.6**

*Q: New to the Claude API. What's the Python skeleton for watching summarized thinking, then the reply?*

A: Open a stream with `client.messages.stream`, loop over its events, and match on `event.type`:

```python
import anthropic

client = anthropic.Anthropic()
prompt = "Is a 20% discount or a $12 coupon better on a $55 book order?"

with client.messages.stream(
    model="claude-opus-5-6",
    max_tokens=16000,
    thinking={"type": "adaptive", "display": "summarized"},
    messages=[{"role": "user", "content": prompt}],
) as stream:
    for event in stream:
        match event.type:
            case "content_block_start":
                print(f"\n[{event.content_block.type}]")
            case "content_block_delta":
                delta = event.delta
                match delta.type:
                    case "thinking_delta":
                        print(delta.thinking, end="", flush=True)
                    case "text_delta":
                        print(delta.text, end="", flush=True)
```

Each `content_block_start` prints the block's type as a label, and the deltas print summary or answer text with `end="", flush=True`. Claude Opus 5.6 sends its summary after the reasoning ends, so expect a pause, and Claude can skip thinking entirely.